An approval on a security control has vanished from the results, and the developer of a hotel group's admin console must decide whether to close its stand-in record and whether anyone should look.

For the Compliance API's daily Security posture check, a row 10 placeholder stands for an attestation that the endpoint showed with no matching stored Activity Feed activity. Resolve it when two runs in a row do not show the attestation. Flag that resolution for review, except in three cases: a newer stored activity explains it, an unresolved row 10 mismatch for the control explains it, or both runs show `descriptive`.

Some runs are ignored in the count. A run that did not read the organization, such as after a 404 or calls that failed after retries, neither counts toward the two runs nor restarts them. The same holds for a run that shows `not_evaluated`.